# Letter to a New Teammate: Going Beyond the Typed Builders in Our Java Client

Welcome aboard. You asked how our service sends Claude API requests that the Anthropic Java SDK's typed builder methods can't express. The SDK has three separate mechanisms, each for a different gap.

1. **The parameter isn't documented.** Use a `putAdditional` method, and feed it trusted input data only.
2. **The JSON body parameter is documented, but the value isn't documented or supported.** Pass a `JsonValue` to its builder method. On a Messages request this fails for `model`, `maxTokens`, and a non-null `thinking`.
3. **A required body parameter must be left out.** Pass `JsonMissing.of()`, which works for only some of them.

You will meet the first mechanism most often in our code:

```java
MessageCreateParams params = MessageCreateParams.builder()
    .maxTokens(1024L)
    .addUserMessage("Hello, Claude")
    .model(Model.CLAUDE_OPUS_5_6)
    .putAdditionalHeader("Secret-Header", "42")
    .putAdditionalQueryParam("secret_query_param", "42")
    .putAdditionalBodyProperty("secretProperty", JsonValue.from("42"))
    .metadata(
        Metadata.builder()
            .putAdditionalProperty("secretProperty", JsonValue.from("42"))
            .build()
    )
    .build();
```

Notice that the body method changes name with depth. A params builder like `MessageCreateParams` has `putAdditionalBodyProperty()`, while a nested builder like `Metadata` has `putAdditionalProperty()`. Both want a name plus a `JsonValue`. To inspect what was added, call `_additionalHeaders()`, `_additionalQueryParams()`, or `_additionalBodyProperties()` on the built params, and `_additionalProperties()` on the built nested object.

The trusted-input rule is a security matter. Whatever goes into a `putAdditional` method can replace a value the client sets itself, a header for example. And if the same name was already set on the builder, the SDK can send both values. Please keep that in mind before wiring any of these calls to a variable you don't control.